For a throwaway test copy of a recipe-planning assistant, a developer wants to skip secret handling on a self-hosted Claude Managed Agents server backed by PostgreSQL. He plans to let the server save credentials as plain text.

The setting `store.allow_unencrypted_credentials` (default `false`) lets the server start without `store.credentials_encryption_key`, the key that encrypts stored credentials. Even with that setting on, four cases still need a key:

- The database has had a key at any point.
- The deployment runs on Docker Compose.
- `git.allowed_hostnames` is set.
- OAuth credentials are stored without a secret manager.

His test copy runs on Docker Compose, so it needs a key whatever the setting says. The Docker Compose install sets one. For a deployment where he supplies it himself, the value is 32 random bytes in base64, passed in the environment variable `CMA_STORE__CREDENTIALS_ENCRYPTION_KEY`.